Instrument hardware details, software and conversion details, and per-run or per-sequence data each get their own top-level place in the Allotrope Simple Model (ASM) hierarchy. According to the Field Classification Guide in the instrument-data-to-allotrope skill of Anthropic's bio-research plugin, hardware info sits in `device-system-document`, software and conversion info in `data-system-document`, and run data in the entries of the `<technique>-document[]` array. All three hang from one root, the `<technique>-aggregate-document`.